**Reducing input tokens without guessing**

A smaller prompt does not guarantee a faster task on the Claude API, because tokens saved up front can come back as an additional call or as more tokens later on. For that reason, the shape of the input is best settled by running an eval rather than by assumption. The options to test fall into three groups: cutting the parts of the prompt that go unused (trim it), holding context back until the model asks for it (defer it), and offering a narrower path into large documents or data (make access efficient).